Newly handed the repository for a museum audio-guide script generator, a developer has the code that calls the Claude API and nothing more: no usage or cost reports, no token logs, no bill total. Her manager still wants a ranked list of ways to spend less.

Reading the request-building code reveals structure, for example a manual inlined into every request or a timestamp interpolated into the system prompt. It does not supply measured spend. From a pure code read, each savings ceiling (the most a given change could save) is therefore quoted as a relative bucket, "largest / medium / small", or as an order-of-magnitude band. Specific figures stay out of the report.

The buckets still let her order the shortlist. She can also propose logging `response.usage` per request, since app-side logs would allow ceilings to be quoted as a percentage of the current bill.